**`$.prompt.submit` in Claude Code mods**

`$.prompt.submit({ text })` is the mods API call that lets a Claude Code mod's background job start a turn when it finds something that needs Claude's attention. `$` is the mods API object that every hook receives as its first argument. By default, Claude reads the submitted text after a sentence that names the mod as the sender. Adding `asUser: true` removes that sentence and sends the text as the user's own words.

```javascript
// Claude sees a sentence naming the mod, then the text
$.prompt.submit({ text: 'The pull request checks are failing.' })

// Sent as the user's own words
$.prompt.submit({ text: 'Look at the failing checks.', asUser: true })
```